The training coordinator at a state library agency hands Beatrice, the organization owner, a single file. It bundles the skills and commands that the cataloging staff have agreed to use, and the coordinator had planned to email it around with instructions.

That file is a plugin, which packages skills and commands for Claude Desktop, and Claude for Government lets an administrator add it centrally in the web portal. Beatrice takes these steps:

1. On the Plugins card, she selects Add plugins.
2. She drops in the plugin's file.
3. She checks the preview.
4. She chooses how members get the plugin.
5. She adds it.

Nothing has to be pushed to the catalogers' computers afterward. Claude Desktop picks up the plugin when it next checks for changes, which it does at launch and while it runs.